`/rewind` in Claude Code can fail with `No files were restored`, and the recovery depends on the cause. With the backups gone, a second `/rewind` fails the same way, so undo the changes by another route: ask Claude to reverse its edits, or restore the files from version control. If Claude Code couldn't write or delete a file after you chose **Restore code**, fix what blocks the write, such as file permissions, and then run `/rewind` again.